Delivery of a `system.message` event in Claude Managed Agents goes to the primary thread and nowhere else. Because this event, which appends system-level context to a session, lands only on the primary thread, subagent models play no part in deciding whether it is accepted. Only the agent's primary model is checked for support. An unsupported primary model, such as Claude Sonnet 5, produces the validation error `model_does_not_support_mid_conversation_system` whatever models the subagents run.